**Refused, errored or ignored: three reactions to a customer-billing mark**

An app that uses Linked billing (beta, part of Claude Platform OAuth) marks certain Claude API requests so that Anthropic bills them to a linked customer's Claude organization instead of the app's own. The feature's request field is `billing_policy`. On an ordinary Messages API call the mark decides who pays, but three features handle it differently.

| Where the mark appears | Reaction |
| --- | --- |
| A request that uses billable code execution features | Refused with a 400 |
| A request inside a message batch | Result is `errored` with an `invalid_request_error` |
| `/v1/messages/count_tokens` | Field accepted with the beta header, then ignored |

Code execution produces the most direct failure. A customer-billed request can't use billable code execution, so the API answers with a 400. The remedy is to send such a request at the app's own expense.

A message batch fails more narrowly. Only the request marked for the customer is refused, and no organization is charged for it. The remaining requests in that batch run as usual, so the problem shows up in the individual result of the marked request.

Token counting doesn't fail at all. Provided that the request carries the header `user-profiles-billing-2026-10-01`, the endpoint takes `billing_policy` and disregards it, which spares the developer from deleting the field first.

Paying for a request yourself is not open to every organization. Anthropic limits some organizations that pass Claude API access on to their customers to billing those customers only. The Claude API refuses their model requests with `linked_billing_required` when the requests don't bill a user profile, the record that represents a linked customer.